So that older copies of an MCP App cart widget in Claude can recognize a newer one, the server attaches an ordering key to each tool result. The TypeScript handler below still returns its text `content`, and puts `seq` and `createdAt` beside the cart items in `structuredContent`. The in-memory `callSeq` is demo-grade; in production, a durable source such as a database row ID should back the key.

```ts
import { registerAppTool } from "@modelcontextprotocol/ext-apps/server";
import { z } from "zod";

let callSeq = 0;

registerAppTool(server, "show_cart", {
  title: "Show cart",
  description: "Render the user's shopping cart as an interactive widget.",
  inputSchema: { items: z.array(z.string()).optional() },
  _meta: { ui: { resourceUri: "ui://cart-demo/cart.html" } },
}, async ({ items }) => {
  const list = items ?? [];
  const seq = ++callSeq;
  const createdAt = Date.now();
  return {
    content: [{ type: "text", text: `Cart rendered with ${list.length} item(s).` }],
    structuredContent: { items: list, seq, createdAt },
  };
});
```

The registering function is `registerAppTool`.